At two in the morning an on-call engineer at an online retailer sees that product recommendations, which come from a graph database on Ultipa, have slowed down. She needs to see what the database is doing now, compare it with earlier hours, and read its logs. On top of that, nobody awake remembers the admin password.

The Ultipa Model Context Protocol (MCP) server in the Claude marketplace has monitoring tools for the first three needs. `get_live_metrics` gives current metrics, `get_metrics_history` gives past metrics for comparison, and `get_instance_logs` returns the logs of the instance, the running database. Two administrative tools cover the rest: `set_log_level` changes the log level if she wants different detail in the logs, and `reset_admin_password` resets the admin password. She can request each step from Claude in natural language.